**Q: Nightly CI job with Claude Code dies on 529s and 429s once retries run out. Any way to make it keep trying?**

Turn on the retry watchdog, which is unset by default:

```bash
export CLAUDE_CODE_RETRY_WATCHDOG=1
```

Intended for unattended sessions such as CI jobs, it makes Claude Code keep retrying `429` and `529` capacity errors past the `CLAUDE_CODE_MAX_RETRIES` count. It doesn't retry everything. Outside fast mode, Claude Code still stops on responses such as a `429` for a usage-credit spend limit or a gateway spend cap that resets on a schedule, and certain out-of-credits `429` responses (v2.1.239 or later). It also stops on a `429` or `529` carrying `x-should-retry: false` (v2.1.311 or later), unless the API couldn't check your usage credits.